# The Python Reference Bootstrap Endpoint for Claude in Office

Anthropic's anthropics/financial-services repository on GitHub includes a reference server at `claude-for-msft-365-install/examples/python-bootstrap`. It is a minimal FastAPI implementation of the `/bootstrap` endpoint for Claude in Office. An administrator hosts a bootstrap endpoint and points the Claude Office add-in at it in order to supply per-user MCP servers, skills or dynamic configuration.

The server does two things with a request. It validates the caller's Entra ID token, and it returns the `skills` and `mcp_servers` for that employee. The choice comes from a simple first-match RBAC (role-based access control) table.

The design separates settings from server code. According to the example's README, everything an adopter needs to change lives in `config.py`, and `app.py` should not need edits. The one exception it gives applies to tenants whose tokens carry no `groups` claim, where the `groups = ...` line in `app.py` is swapped out.

Three names in `config.py` define the behavior. `SKILLS` and `MCP_SERVERS` are the full catalog of what can be handed out to employees. `RULES` is the table that selects from that catalog. The first rule that matches wins, so the order of the table matters. At the bottom sits a rule with an empty `when: {}`, which is the default.

A rule can also be limited to one Office host, meaning the Office application in which the add-in is running. The README writes the option this way:

```
"app": "word" | "excel" | "powerpoint"
```

The server parses the host from the `X-Claude-User-Agent` header that the add-in sends.